**`client.beta.organization.ipAllowlist` (Anthropic TypeScript SDK, beta)**

`client.beta.organization.ipAllowlist` gives access to an organization's IP allowlist in the Anthropic TypeScript SDK. The beta resource has two methods: `retrieve` sends GET `/v1/organizations/ip_allowlist` to read the allowlist, and `update` sends POST `/v1/organizations/ip_allowlist` to change it. No ID is passed to either one, only a parameters object, and each returns a `BetaIPAllowlist`.

```ts
client.beta.organization.ipAllowlist.retrieve({ ...params }) // GET
client.beta.organization.ipAllowlist.update({ ...params })   // POST
```